A chess coaching app uses the Claude API to explain players' mistakes. Its developer keeps two separate score logs, one for the positions studied while editing the prompt and one for positions set aside, and has never lined them up.

The `/claude-api hillclimb` workflow puts them next to each other. In its final report, the per-round table shows the train score (cases read during iteration) beside the test score (held-out cases) for each round of changes. Reading down the two columns gives the generalization-gap trajectory: how far performance on familiar cases drifts from performance on unseen ones as tuning continues.

If the columns diverge round over round, for instance train climbing while test stays flat, the report states that explicitly in words. It does not leave the reader to spot the pattern among the numbers.